**We run agents at a large company. Is the memory in Claude Managed Agents meant for enterprise use, and what controls come with it?**

Anthropic says memory for Claude Managed Agents is built for enterprise deployments, and it names three controls: scoped permissions, audit logs, and full programmatic control. Scoped permissions let memory stores be shared across agents with different access scopes, such as a read-only org-wide store alongside per-user stores that allow reads and writes. Audit logs track all changes and show which agent and session a memory came from. On the programmatic side, memories are files that developers can export and manage via the API. The feature was announced in public beta on the Claude Platform.